**Before a leak and after one: Entra federation to the Claude API**

Two measures address the risk of Microsoft Entra tokens being traded for Anthropic access tokens by the wrong party. The first is set up ahead of time: narrow the set of identities allowed to exchange by matching on the managed identity's object ID, which the token carries in its `oid` claim. The second applies once a token has leaked, for instance after being pasted into a shared log: disable the rule that accepts it. Both act on the same resource, the Anthropic federation rule.